Rule 6 of datapack-builder, the skill in Anthropic's Investment Banking plugin that builds financial data packs as Excel workbooks, tells Claude to use formulas for all calculations and never to hardcode a calculated value. It names four categories that must be formula-based: subtotals, totals, ratios and derived metrics. The reason the skill gives is that "This ensures accuracy and allows for dynamic updates."